**Picking between two toolsets for an installed drawing program**

*Target is a drawing program installed on a machine, not a website. Browser toolset okay?*

Choose the computer toolset for that. Anthropic's Python and TypeScript SDKs have two beta toolsets, and each gives Claude a different way of working. The computer toolset runs the computer use tool: Claude receives screenshots of a desktop and acts through the mouse and keyboard, which suits a program on the desktop. The browser toolset runs the browser use tool, where Claude navigates to webpages, reads them and interacts with them. If your drawing app were a webpage, the browser use tool would be the match. For a desktop program, supply the desktop and a driver that operates it.